**How to diagnose a key problem with the Compliance API**

Several Claude Compliance API errors point at the API key, and each needs a different repair. None of them clears by resending with the same key untouched.

1. **Check for 401 Unauthorized.** The API does not recognize the key, or the key has been deactivated or has expired. Re-enable it or replace it, and only then send the request again.

2. **Check for 403 Forbidden.** Create a key that carries the missing scope, or switch to the right key type. A missing-scope response has type `permission_error` and shows both sides of the mismatch:

   ```text
   Missing required scopes. Got: ['read:compliance_activities'] Needed one of: ['read:compliance_user_data', 'read:org_audit']
   ```

   Here the key holds `read:compliance_activities`, and either listed alternative would satisfy the scope check. If the 403 came from deleting a project or a file, consider also that organization settings may have refused the delete.

3. **On a 400 of type `invalid_request_error`, read `error.details.error_code`.** The value `api_key_not_restricted_to_organization` comes with this text:

   ```text
   The Compliance API is on for this organization and off for its parent organization, and this key is not restricted to this organization. Create a new key restricted to this organization.
   ```

   It affects a linked Claude Console organization with Enterprise Frontier Safeguards, a setup in which certain endpoints stay usable while the parent's Compliance API is off. The key was made before the API turned on for that organization alone, so it can span all organizations under the parent. A new Console Admin API key created in that organization is restricted to it and resolves the error.

4. **When escalating to support,** supply the value of the `request-id` response header.